**Worked example: stacking cost levers on a Claude Sonnet 5 triage agent**

This walkthrough follows Anthropic's 20-issue triage job on Claude Sonnet 5 through successive changes. Apart from the caching-off baseline, the figures come from runs on August 19, 2026, three per setting, with thinking left at the model's default.

**Starting point.** With prompt caching off, one run cost $3.36 USD.

**Step 1: cache repeated context.** With prompt caching on and nothing trimmed, a run cost $0.57 USD.

**Step 2: trim the input.** Resizing images and using tool search brought a run to $0.42 USD, a further 26%. The two steps combined saved 88% against the starting point (87.5% before rounding). On a long variant of the job, the same trimming moved the cost from $1.38 USD to $1.09 USD, or 21%.

**Step 3: try a context lifecycle lever.** These levers act on the context that an agent builds up, and each was added separately to the $0.42 USD configuration. Context editing, which clears tokens once the prompt passes a set size, made the run 73% more expensive. Compaction ran a single time, close to the end, for a 7% saving, below the 10% that Anthropic required to count a change. The prune targets search results over 2,000 characters, found none, and changed nothing. On this short job, none of the three improved on step 2.

**The cache side of step 3.** On the long variant, changing the context came with fewer cache hits. Cache reads made up 95% of prompt tokens with no lever, against 85% under either context editing or the prune. For the prune, the first request after a task boundary read 89% from the cache, and all other requests read 81%.